Version 0.0.1 of the `@ag-ui/claude-managed-agents` adapter interrupts a Claude Managed Agents session that is parked on a repl call, because it treats that state as unanswerable. A session ends up there when a custom tool is called from within a repl script. Anthropic's copilot-kit-ag-ui quickstart works around this with an instruction to make visual tool calls directly, outside any repl script, and it says to remove that line after the adapter gains handling for repl suspension. The instruction is part of the system prompt of the `financial-assistant` agent.